AppScreens, as listed in the Claude marketplace, bundles one connector and six skills. The connector is named Appscreens and connects to `api.appscreens.com`. The skills are:

- `app-release-prep`
- `appscreens`
- `screenshot-ab-test`
- `screenshot-audit`
- `screenshot-inspiration`
- `screenshot-reference-match`

Together they cover making editable App Store and Google Play screenshots and the work around them, such as audits, tests and release preparation.